**Taking a break from a plugin without losing its files**

Hiroshi, a graduate student, wants to remove a Claude Code plugin for the semester but keep the files it has built up. It is installed in only one place.

That detail matters. Uninstalling a plugin's only remaining installation deletes its options, its secrets and its data directory, `~/.claude/plugins/data/<id>/`. To preserve the directory from the shell, he passes `--keep-data`:

```bash
claude plugin uninstall formatter@my-marketplace --keep-data
```

Inside a session, the equivalent is selecting **Yes, uninstall and keep its data** when `/plugin` asks about the data. Both choices cover the data directory, so he should expect the options and secrets to go.

The directory also remains without his asking when another installed plugin uses the same folder, such as a plugin whose ID differs from this one only in letter case.